Leads are not authorities, so a statute or case suggested by a research roadmap has to be confirmed before a law clinic student puts it in any document. The roadmap in question comes from `/research-start`, a command in the legal-clinic plugin of Anthropic's claude-for-legal repository. The rule that no citation goes into anything unverified is one of the verification habits that the same plugin's onboarding skill, `/ramp`, teaches new students.